**Test connection in a Claude Tag connect form**

The **Test connection** button, present on some Claude Tag connect forms, can run its check against the service's default host instead of the host the admin entered. A key for a regional or self-hosted instance may therefore fail the test while being perfectly valid. A failed test doesn't block saving the connector, and once saved, the credential goes only to the hosts listed under **Allowed websites**.